**Q: Is there a flag to switch between "what we configured here" and "what's in effect" when listing Claude Tag workspaces? I'm on PHP.**

Yes. In the PHP SDK it's `includeInherited`, which is the `include_inherited` query parameter of the Claude Tag API (beta, for Claude Enterprise organizations only). Every `GET` request that returns Slack channels or workspaces accepts it, and its value decides what goes in `settings`. With `false`, you get what the channel or workspace stores itself. That's the default, so omitting the parameter gives the same view. With `true`, you get the values that apply after inheritance across the levels: the channel, its workspace and your organization's Slack defaults. Java spells the parameter `includeInherited` too, while C# and Go use `IncludeInherited`.